`OTEL_METRICS_EXPORTER`, when set to `prometheus`, turns on the Prometheus metrics endpoint of a self-hosted Claude Managed Agents server, which is otherwise off.

```bash
OTEL_METRICS_EXPORTER=prometheus
```

With no address set, the endpoint listens on `localhost:9464`, and only the same machine can reach it. The endpoint never asks for a credential, so its location decides who can read it. Enabling it through the server Helm chart gives a wider exposure: it opens port 9464 on every server pod to anything that has a route to the pod's address, unless a NetworkPolicy blocks the traffic.